**Decision guide: user scope or project scope for an MCP server in Claude Code**

`claude mcp add` saves the command that starts an MCP server, and its `--scope` option decides who gets the server's tools. Without the option, the scope is `local`: only you, in one project.

| Your need | Option | Saved in |
|---|---|---|
| The tools in all of your own projects | `--scope user` | `~/.claude.json` in your home folder |
| The tools for everyone who clones the repository | `--scope project` | `.mcp.json` in the project's root folder |

A scope is fixed once the server is added. Changing it means running `claude mcp remove` and adding the server again.

**The scope shapes the start command.** That command must work wherever Claude Code runs it. At user scope it runs in each project you open, so give the full path to the server's file. This example starts a server built with the MCP Python SDK:

```bash
claude mcp add --scope user rooms -- \
  uvx --from "mcp[cli]==2.4.0" mcp run /path/to/server.py
```

At project scope, teammates clone to different places, so use a relative path such as `path/to/server.py` and start `claude` in the root folder.

**Check either choice.** The `Added` reply only confirms that the command was saved, without being run. Run `claude mcp list` to see `✔ Connected` or `✘ Failed to connect`. A project server that you haven't approved yet shows `⏸ Pending approval`.

**Project scope brings a duty.** Because `.mcp.json` contains commands that Claude Code executes on your computer, edits to it deserve the same careful review as code. API keys stay out of it.